A help-desk software team has built a triage agent that must read tickets from an internal tool behind an OAuth login. Until now, an engineer pasted a token in by hand for every new agent.

Self-hosted Claude Managed Agents offers workload authorization grants (beta) for this. The self-hosted server signs a short-lived JWT identifying the agent and trades it at the authorization server for an access token. Once the operator has set up the server, the agent's developer does four steps for each agent that calls the MCP server:

1. Declare the MCP server on the agent.
2. Have the authorization server allow the agent.
3. Create a vault and add a `wag` credential to it.
4. Check the response for the scope or tenant that was sent.

A second agent that needs the ticket tool goes through the same four steps.